Quoting jobs at a 3D-printing shop involves a clumsy habit: whenever one value in a settings file must change, the shop's prompts tell Claude to write a Python script that regenerates the whole file, because Python is all its sandbox runs.

The limit comes from `code_execution_20250522`, the legacy version of the code execution tool on the Claude API, whose capabilities are Python only. Version `code_execution_20250825` and later versions support Bash commands and file operations, so Claude can run shell commands and create or edit files in the sandbox. The tool entry becomes:

```json
{"type": "code_execution_20250825", "name": "code_execution"}
```

The shop's Python cost calculations keep working exactly as before. If its code reads responses programmatically, that part needs review: results arrive as `bash_code_execution_result` and `text_editor_code_execution_*_result` in place of the legacy `code_execution_result`.